**The MCP server runs on another machine, so why worry about my worker?**

*Our MCP server sits on a separate box from the sandbox worker. Doesn't that separation mean a bad server can't affect the worker host?*

No, because the path runs through the model. In Claude Managed Agents (beta), a self-hosted sandbox worker can act as an MCP client and serve a server's tools as custom tools, which are tools your own code executes. Each wrapped tool's name, description, and results land in the model's context as untrusted input. That text can influence what the agent does with its other tools, and one of those is `bash`, which runs on the worker host. Where the server is hosted doesn't change this, so wrap only MCP servers that you operate or trust.